A transcript viewer for a consulting firm's reviewers renders only plain text from claude.ai chats. For a conversation where work carried on in a session in the cloud, reviewers see the request but none of the steps taken. The developer starts planning code to stitch two records together.

No stitching is needed. The Compliance API chat endpoints, for Claude Enterprise organizations, return chats in the unified Claude experience like any other chat, so one that continues in a cloud session comes back as a single chat.

The steps are in each message's `content`, returned by `GET /v1/compliance/apps/chats/{chat_id}/messages`. A `tool_use` block holds the tool's `name` and `input`. A `tool_result` block holds the output, matched by `tool_use_id`, and can also hold connector text kept in a file. The viewer should render both block types and pair them through `tool_use_id`. Some documented exceptions limit what chat messages return.